**Q: Is there any way to work with Bing Webmaster Tools from inside Claude?**

A: Yes. The Claude marketplace on claude.com lists a plugin called Bing Webmaster Tools by Markifact, and its stated purpose is to let users manage and report on Bing Webmaster Tools in Claude. According to the listing, the management side covers submitting URLs and sitemaps, blocking and unblocking URLs, and adding and verifying sites. The reporting side covers Bing clicks, impressions, positions, crawl stats and keyword research. The listing also says that every change waits for the user's approval. The plugin's marketplace page has an "Add to Claude" link for adding it.